**Q: Once Claude's second call shows up at my MCP tool, the file has arrived and I can run the tool, right?**

Not yet. In the experimental `io.modelcontextprotocol/files` extension, the second call of an upload repeats the first call's arguments and adds `requestState` (the string your server issued with its upload request) to `params`. It doesn't prove that the bytes arrived. Start with two checks, in order:

1. Verify that you issued `requestState` and that it hasn't expired or been used.
2. Compare the tool name, the arguments, and the user with what `requestState` holds. Compare arguments as JSON values, so member order and number spelling don't matter.

Return JSON-RPC error `-32602` if either check fails. Checking the files in storage comes next.